# Lab exercise: one CLI sign-in, two kinds of EFS work

**Goal.** Learn when the active `ant` CLI profile matters for a company that offers Enterprise Frontier Safeguards (EFS) to its customers.

**Setup.** Your organization carries customer traffic in two workspaces. One has EFS on and the other doesn't. You've signed in under a CLI profile for each, named `efs-customers` and `sandbox`.

## Part 1: onboard a customer

Onboarding calls are the user profile and eligibility list calls. With `sandbox` active, they still work, because they accept a credential for any workspace in the organization that carries your customers' traffic. CLI sign-in is the credential to use on your own machine. A workload making the same calls would use a Workload Identity Federation token with the `workspace:developer` scope.

## Part 2: send a Messages API request

Here the profile decides the outcome. A Messages API request travels through the workspace its credential acts on, so a request made under `sandbox` goes through the workspace without EFS. It can return successfully anyway, which means a good response proves nothing about coverage.

Switch profiles and confirm before sending:

```bash
ant profile activate efs-customers
ant auth status
```

The first command activates the profile for the EFS workspace, and the second confirms it.

## Part 3: think about refusals

*Question:* The workspace is now correct, but the request carries no approved user profile ID. What can happen?

*Answer:* Anthropic can refuse it once EFS is on. For that reason, a company converting an existing workspace with traffic first gets its customers' user profiles approved, sends their IDs, and moves any other traffic elsewhere.